A calculator tool for Claude supports four operators, and its input definition should list exactly those. In the Anthropic Ruby SDK, an enumerated field like this gets the type `Anthropic::InputSchema::EnumOf`, with the values in square brackets. It is declared inside an `Anthropic::BaseModel` subclass with the same name-and-type form as `required :lhs, Float`:

```ruby
required :operator, Anthropic::InputSchema::EnumOf[:+, :-, :*, :/]
```

Match the values as symbols in the tool's `call(expr)` method:

```ruby
case expr.operator
when :+ then expr.lhs + expr.rhs
when :- then expr.lhs - expr.rhs
when :* then expr.lhs * expr.rhs
when :/ then expr.lhs / expr.rhs
end
```